# Worked Example: Requiring Tests Before Claude Stops

Suppose a developer using Anthropic's hookify plugin wants Claude to run tests before ending its work. The hookify README gives this rule for the job:

```markdown
---
name: require-tests-run
enabled: false
event: stop
action: block
conditions:
  - field: transcript
    operator: not_contains
    pattern: npm test|pytest|cargo test
---

**Tests not detected in transcript!**

Before stopping, please run tests to verify your changes work correctly.
```

**The trigger.** With `event: stop`, the rule is checked when Claude wants to stop.

**The condition.** This rule uses the advanced format, a `conditions` list whose entries each give a `field`, an `operator` and a `pattern`. A hookify rule fires only if every listed condition matches; here there is one. It reads the `transcript` field and uses `not_contains`, so it matches when test commands are absent from the session transcript.

**The action.** Hookify's `action` is either `warn` or `block`. `warn`, the default, shows the message and lets things proceed. This rule sets `block`, so Claude is kept from stopping when no test commands appear in the transcript.

**Why it ships disabled.** The example has `enabled: false`, and the README says to turn it on only when strict enforcement is wanted. When that time comes, `/hookify:configure` enables or disables existing rules through an interactive interface, and `/hookify:list` shows all rules. Enabling or disabling needs no restart, and hookify rules take effect on the very next tool use. `/hookify:help` is available for further help.